A lab assistant app submits simulations to a cluster, and one job hangs forever. The developer expected a timeout to close the matter, but the agent keeps pausing again and again.

With async tools on the Claude API (on models that support them), the time limit applies to one call of the wait tool, which Claude uses to wait for a slow result. The limit is the smaller of `timeout_seconds`, which Claude may set in the call, and `max_wait_seconds`, set in the tool's declaration. With 120 and 600, the application holds the wait call for at most 120 seconds. With neither set, there is no limit, so the developer should consider one of his own.

Since Claude can call `wait` again afterward, the limit doesn't dispose of the hung job. To give up on a call that never finishes, the application has to end the call.